A paralegal is about to open two exported files of contract data in Excel and asks why the security lead cares more about the one full of quotations.

The README for the `diligence-grid` template, in Anthropic's anthropics/claude-for-legal repository, explains the concern. It says counterparty-uploaded contracts routinely contain strings that Excel and Google Sheets would execute as formulas the moment the deal team opens the file, unless they are neutralized. Its examples are `=HYPERLINK(...)` used for exfiltration and `=cmd|...` DDE on older Excel.

Of the two CSVs, the sources file, `./out/diligence-grid-<date>_sources.csv`, is the larger exposure, because verbatim quotes are the attacker-controlled surface: they reproduce text from the uploaded documents word for word. The template's mandatory defense has the `grid-writer` worker prefix a single apostrophe to any cell beginning with `=`, `+`, `-`, `@`, tab or carriage return.